The sample Claude Code Productivity Report in Anthropic's `claude-code-monitoring-guide` repository compares team productivity "Before Claude" and "After Claude" on five measures. Average feature implementation time appears in a chart of its own (4.2 days before, 3.1 after). The other four each carry a percentage change: commits per week (8.2 to 9.6, +17.1%), review cycles (2.4 to 2.1, -12.5%), merge time (7.5 to 6.3 hrs, -16.0%) and PR size in lines of code (165 to 145, -12.1%). Every figure is sample data and not a measured result.